Platform support for structured outputs, the feature that makes Claude's responses follow a schema, spans seven listings, all marked stable. They are the Claude API, Amazon Bedrock, Amazon Bedrock (bedrock-runtime), Claude Platform on AWS, Claude Models on Google Cloud (Anthropic managed), Claude Models on Google Cloud (Google managed) and Microsoft Foundry.